**Migration plan: outgrowing the quickstart worker in Claude Managed Agents**

Most teams begin self-hosting Claude Managed Agents (beta) with the setup from the self-hosted sandboxes quickstart: a single `ant` CLI worker that polls without pause and runs all sessions inside one process. A worker is the program on your own infrastructure that claims queued work and executes the agent's tool calls. The quickstart setup answers both deployment questions for you. It claims work in the always-on way instead of the webhook-triggered way, and it runs sessions in process instead of in a sandbox per session. Revisit those answers one at a time.

**Step 1: check whether sessions can share a directory.** In process, the worker that claims a session also executes its tool calls, and it does so in one shared working directory. If you need stronger isolation, meaning a fresh filesystem, resource limits, or per-session network controls, move to sandbox per session, where a poller launches a new sandbox for every session it claims. A Helm chart exists for Kubernetes. This step does not force you off the CLI, because the `ant` worker supports sandbox per session just as the SDK workers do.

**Step 2: list the features that the CLI lacks.** The `ant` worker cannot be triggered by webhooks and cannot handle custom tools. Needing either one means switching to an SDK worker in Python, TypeScript, or Go. Those workers still support always-on polling, so the switch can leave your claiming pattern unchanged.

**Step 3: review memory stores.** They work before and after the move. The CLI worker applies default sync settings, and the SDK workers let you configure sync. A need to tune sync is therefore a third reason to adopt an SDK worker.